**Tight parameter schemas in the `build-mcp-server` skill**

The `build-mcp-server` skill's tool-design reference (`mcp-server-dev` plugin) recommends tight parameter schemas for MCP tools, on the grounds that every constraint expressed in the schema is one fewer thing that can go wrong at runtime. It offers these replacements for loose types:

| Parameter | Instead of | Use |
|---|---|---|
| An ID | `z.string()` | `z.string().regex(/^usr_[a-z0-9]{12}$/)` |
| A limit | `z.number()` | `z.number().int().min(1).max(100).default(20)` |
| A choice | `z.string()` | `z.enum(["open", "closed", "all"])` |